Years ago, an insurance broker's network team created a friendly alias, `mailbox.example.com`, for its mail machine. The machine's certificate was issued to `smtp01.example.com` alone. A developer setting up warning emails for quote-comparison agents wonders whether the alias will do.

It won't. On a self-hosted Claude Managed Agents server, the SMTP server's certificate must match the value of `mail.host`, so the name to enter is the one that the certificate covers. Her deployment uses Docker Compose, where `mail.host` should be the full hostname, which also rules out the short `smtp01`.

```yaml
mail:
  host: smtp01.example.com
  from: cma-server@example.com
  recipients:
    - broker-it@example.com
```

Her server also has to trust that certificate, and it can be set up to trust the broker's own certificate authority. After a restart, the `check-mail` command sends a test email and reports whether the SMTP server accepted it.